# Code review: a shell script that reports workspace overrides

The script under review calls the Claude API's beta List Workspace Rate Limits endpoint and is meant to print every override, that is, every rate-limit value stored at the workspace level.

```bash
curl "https://api.anthropic.com/v1/organizations/workspaces/$WORKSPACE_ID/rate_limits?include_inherited=true&limit=5" \
    -H 'anthropic-version: 2026-10-21' \
    -H "Authorization: Bearer $ANTHROPIC_API_KEY" \
  | jq '.data[].limits[] | select(.value != .org_limit) | {type, value}'
```

**Comment 1: entries can be lost.** `limit=5` caps the page at five items (the allowed range is 1 to 1000), yet the script ignores `next_page`. Either pass that opaque cursor back as `page` until it comes back `null`, or drop `limit`. Without `limit`, the endpoint returns every matching entry in a single page with `next_page` set to `null`, which suits this script.

**Comment 2: the filter tests the wrong field.** Each item in `limits` has a limiter `type` (such as `requests_per_minute` or `input_tokens_per_minute_cache_aware`), `value`, `org_limit` and `source`. The field that marks an override is `source.type`: `"workspace"` means that an override is stored and `value` is that override, while `"organization"` means that none is stored and the organization's value applies. Organization-sourced items appear only with `include_inherited=true`, and their `value` equals `org_limit`. An override that happened to match `org_limit` would slip past the current comparison.

**Comment 3: the headers are fine.** Bearer authorization with `$ANTHROPIC_API_KEY` is correct, and `anthropic-version` is optional here.

Revised version:

```bash
curl "https://api.anthropic.com/v1/organizations/workspaces/$WORKSPACE_ID/rate_limits?include_inherited=true" \
    -H 'anthropic-version: 2026-10-21' \
    -H "Authorization: Bearer $ANTHROPIC_API_KEY" \
  | jq '.data[].limits[] | select(.source.type == "workspace") | {type, value}'
```